Calling Claude on Google Cloud (Google managed) with curl relies on an access token from the gcloud tool, not on an `api-key` header like the one in the Microsoft Foundry example. The token is printed from application-default credentials when the command runs and is sent as a bearer token in the `Authorization` header:

```bash
-H "Authorization: Bearer $(gcloud auth application-default print-access-token)"
```